**Q: Experienced API user here. Can a conversation containing hosted web search results be replayed anywhere, say under a different organization? A Claude Code error about decrypting search content made me wonder.**

Not under a different organization. Results from the Claude API's hosted web search tool include encrypted fields, and only the API is able to read them. When a request replays content that the API can't decrypt, it refuses the request, and content produced for a different organization is one example of that.

In Claude Code, the refusal is a 400 with wording such as ``Invalid `encrypted_content` in `search_result` block`` or `Failed to decrypt web search result content`. Output from a hosted code execution program that read those results is encrypted by the API too.